You exported `ANTHROPIC_GOOGLE_CLOUD_PROJECT` and `ANTHROPIC_GOOGLE_CLOUD_WORKSPACE_ID`, yet a command-line request ended in an authentication error, or it went to the Claude API under a different credential you had configured. Both outcomes match a CLI version that doesn't support Claude Models on Google Cloud (Anthropic managed), since such a version disregards those variables. To get support, update to or install the latest version of the `ant` CLI.